# How to cut prompts in Claude Code with the Bash sandbox

This setup suits local iteration when you want Claude Code to interrupt you less often but don't want the auto mode classifier, a model that reviews actions in your place. It pairs Manual mode (config value `default`) with the built-in Bash sandbox running in auto-allow mode.

The two parts do different jobs. Whether Claude asks before an action is a matter for the permission mode. What a running action can reach is a matter for the Bash sandbox and for any outer isolation boundary around Claude Code.

**Before you start:** confirm that you are on macOS, Linux, or WSL2, the platforms where the built-in Bash sandbox runs.

## From inside a session

1. Launch Claude Code in Manual mode:

   ```bash
   claude --permission-mode default
   ```

2. Open the sandbox options:

   ```text
   /sandbox
   ```

3. Select auto-allow.

## From a settings file

You can skip the `/sandbox` step by turning the sandbox on in a settings file. Two keys are involved, and each needs the value `true`:

| Key | Value |
| :- | :- |
| `sandbox.enabled` | `true` |
| `sandbox.autoAllowBashIfSandboxed` | `true` |

Then start Claude Code in Manual mode with the same command as in step 1.

## What to expect

The result is fewer prompts, not zero. Some commands continue to ask for approval in auto-allow mode, so plan to be available to answer them.